Looking up a plugin-provided stdio MCP server in Claude Code reveals its environment variable names but not their values, and not the command or arguments it runs with either. That hiding was introduced for stdio servers that come from plugins in version 2.1.285 on September 29, 2026. The command whose output changed is `claude mcp get`.